Fast mode is a high-speed configuration available for select Claude models. It returns lower-latency responses in exchange for a higher cost per token. Within Claude Code, fast mode can be used in two ways: on consumption-based plans, and through usage credits for users on subscription plans. Anthropic's docs list the supported models and pricing.